`organization_uuid`, a field of the `compliance_api_accessed` activity, is `null` when a request to the Compliance API Security posture endpoint used a key for the parent organization. The endpoint is `GET /v1/compliance/organizations/{organization_id}/security_posture`. For these requests, the field cannot identify which linked organization was read; the activity's `url` names that organization instead.